The deal-screening skill in Anthropic's anthropics/financial-services repository explains how Claude should obtain and keep a fund's investment criteria. If this is the first screening, Claude asks for the criteria upfront. Once they are confirmed, it saves them in memory for future deals. The criteria supply the Target column of the skill's pass/fail table, which covers items such as revenue range, EBITDA margin, sector fit and geography.